**When my Anthropic SDK middleware calls its next handler, is that always the network send?**

Only for the last middleware in the chain. The next handler is a parameter that each middleware function receives along with the outgoing request. For every middleware except the final one, it is the middleware that follows. For the final one, it sends the request with the HTTP client.

Take a client with a logging middleware registered first and a timing middleware second. Logging forwards to timing, and timing's next handler does the sending. The response returns in reverse: from the HTTP client to timing, then logging, then the SDK. This round trip repeats for each attempt, automatic retries included, and your application code gets the result once the last attempt is done.